**What is an agent proxy destination?**

*Q: `ccr_agent_proxy_destination_created` appeared in our Compliance API activity feed. Is that another kind of credential?*

No. This activity (object `CcrAgentProxyDestinationCreated`), returned by `GET /v1/compliance/activities`, records the creation of a destination for the Claude Code agent proxy. A destination is a server to which a rule can send a session's allowed outbound requests in place of the host each request names.

A credential is a different object: it holds secrets that the proxy injects into requests, and its creation is logged as `ccr_agent_proxy_credential_created`. The destination event identifies the new destination with `destination_id` (e.g. "apd_01HX...") and its agent proxy profile with `profile_id` (e.g. "capp_01HX...").